**Projects in Claude Code**

A Claude Code project is one ongoing conversation held at claude.ai/code or in the desktop app. From it, Claude starts parallel sessions called threads, passes the project's instructions to each, and shows you which threads need you. Threads run in the cloud, or on your computer through Remote Control when you ask for that. Projects are in public beta on the Pro, Max, Ultra, Team, and Enterprise plans.